**"Your organization's policy sets which domains cloud sessions can reach."**

This message can appear in Claude Code's environment dialog after you select **Network access** for a personal cloud environment, such as **Default**. It tells you that an Owner has to allow a domain before your cloud sessions can reach it. Seeing it confirms that the organization has the unified HIPAA configuration applied, and looking for it is the way to check.